In a litigation discovery pipeline, a developer guesses each filing's cost from its page count and flags anything over a few hundred pages as "expensive." The guess is shaky for files near the cutoff, and the pipeline runs on Claude Haiku 5.5, where the cutoff matters.

Token counting on Claude Platform is the way to settle it. Claude Haiku 5.5 switches to long-prompt prices once a prompt exceeds 100,000 tokens: $0.50 USD per million input tokens and $2.50 USD per million output tokens, compared with $0.10 USD and $0.50 USD at or below that length. To learn which pair applies to a given filing, the developer runs token counting with the model set to `claude-haiku-5-5`. A prompt that counts above 100,000 tokens falls under the long-prompt rates, and one at 100,000 or less falls under the lower ones.